**Prefix check troubleshooting without a clear culprit**

The prefix check is the Claude API's test that content before a preserved `thinking` block is what it was when a model such as `claude-opus-5-5` produced the block. Two situations call for specific comparisons. If blocks fail and a proxy or library that isn't yours sits in between, compare what it sends with what you sent. If you have only a suspicion, no error, and you aren't using Claude Code, capture the request bodies of a conversation with a compaction or a tool change. Compare each body with the previous one, leaving out its new turns.